Passing Claude's responses through to end customers who wrote the prompts themselves makes an offering promptable on Claude Platform. In this arrangement the end customer decides what to send, and what returns is Claude's response to it. Since the choice between promptable and non-promptable rests on the abilities of end customers, a product built this way falls on the promptable side. The example that matches this pattern is the model gateway or resold API access.